**Q: We're syncing game state over the Zoom Video SDK command channel. If a player joins five minutes in, they'll get the earlier commands replayed to them, won't they?**

They won't. Commands sent over the Zoom Video SDK command channel are not persisted, so a participant who joins late does not receive the commands that were sent earlier. The Windows example in the Zoom plugin from Anthropic's knowledge-work-plugins repository states it this way: "Commands are not persisted - late joiners won't receive previous commands." Game state synchronization is one of the use cases that the example lists for the channel, and the rule applies there too: your player who arrives at minute five misses every command broadcast during the first five minutes.